A new sales engineer forwards a customer drawing and wonders how an assistant could know whether this particular factory is able to make the part.

In Anthropic's Claude for Manufacturing plugin, the `customer-inquiry-intake` skill does not judge against manufacturing in general. Step 1 of its bid/no-bid process, which ends in a recommendation on whether to quote, checks the request against what the plant can actually build. The yardstick is the plant's capability profile, captured earlier by the plugin's `onboarding` skill, which a user starts by saying "set us up".

The profile covers five things:

- materials
- processes
- size envelope
- demonstrated tolerance capability
- certifications held

If no profile exists, the check cannot run. The skill then requires the recommendation to state that it is constraint-free, since an unqualified "bid" that skipped the check reads exactly like one that passed it.